**Archived vaults can still hold secrets**

Archived vaults and credentials deserve a second look if the archiving happened on a self-hosted Claude Managed Agents release before 0.20.0. Their secrets can remain in your database or secret manager until you delete the items, which you can do before or after the upgrade. As a separate task, check which secrets need replacing, because earlier releases could expose them.